A language-tutoring app edits its tutor agent every week. The developer has been cloning the agent by hand before each edit, so that a test group can stay on last week's behavior while everyone else gets the newest.

Claude Managed Agents versioning makes the clones unnecessary. In the Anthropic Terraform provider, where `anthropic_beta_agent` calls a beta API, every change to an agent publishes a new version. The `version` attribute starts at 1 and increases with each apply that changes the agent.

What a session names decides which version it uses. A session that names only the agent's ID gets the latest version. One that names a version along with the ID stays on that version. The app can start ordinary lessons with the ID alone, and start the test group's sessions with the ID plus last week's version number.